The reference for the breakdown-diagnosis skill in Claude for Manufacturing tells Claude to read what a close-out note actually says, throwaway words included. A close-out note is the text a technician writes when closing a maintenance work order. The reference names "again" as the single highest-signal word in such a note, and places "still," "same as last time," "temporary fix," and "needs proper repair when we have time" alongside it. Each of these, it says, is a technician indicating that the problem remains unresolved.